`TASK_TEMPLATE` is the Python string that formats one task's section of the report in the Claude Cookbook "Tool evaluation" notebook (September 10, 2025). Each section lists the prompt, the ground truth response, the actual response, a ✅ or ❌ correctness indicator, the duration, and the tool call metrics as JSON. It ends with the agent's summary of its steps and its feedback on the tools, either of which prints as "N/A" when missing.

```python
TASK_TEMPLATE = """
### Task

**Prompt**: {prompt}
**Ground Truth Response**: `{expected_response}`
**Actual Response**: `{actual_response}`
**Correct**: {correct_indicator}
**Duration**: {total_duration:.2f}s
**Tool Calls**: {tool_calls}

**Summary**
{summary}

**Feedback**
{feedback}

---
"""
```